**New to this. I want to test my shopping agent against a product review that hides malicious instructions. Can I just add it to the demo catalog?**

The commerce-trust-safety skill in the commerce-builder plugin (anthropics/commerce-agents) says to keep it out of there. Its first rule for adversarial evals, meaning tests that feed an agent hostile content, is that poisoned listings, reviews, and messages live in eval fixtures. Those fixtures are merged in for an eval run and otherwise stay outside the demo data and the catalog data. Your review with the hidden instructions therefore belongs in a fixture that the run pulls in, and a poisoned listing or message would be handled the same way.